Moving a Claude workload from Amazon Bedrock to Google Cloud doesn't remove the option of a fixed thinking budget on a supporting model such as Claude Opus 4.5. Amazon Bedrock, including `bedrock-runtime`, offers it, and so does Claude Models on Google Cloud whether Google managed or Anthropic managed. Microsoft Foundry, the Claude API, and Claude Platform on AWS complete the list. The feature is extended thinking, thinking type `"enabled"`, which is deprecated.